**`anthropic` (Python) and `Anthropic` (C#): tracing installs side by side**

`anthropic` is the pip package and `Anthropic` the .NET package of the Anthropic SDK. For OpenTelemetry tracing, each language has an SDK command and a follow-up that is needed only if the application doesn't use the OpenTelemetry SDK yet and has to print spans.

Python:

```bash
pip install --upgrade anthropic
pip install opentelemetry-sdk
```

C#:

```bash
dotnet add package Anthropic
dotnet add package OpenTelemetry.Exporter.Console
```